**The `/claude-api migrate` command in Claude Code**

`/claude-api migrate this project to the latest Claude Opus model` is a command entered in Claude Code. It has Claude Code migrate a project's code to a newer model, in this wording the latest Claude Opus model. Developers whose code calls Claude Models on Google Cloud (Google managed) can use it when they move to a newer model.

```text
/claude-api migrate this project to the latest Claude Opus model
```